Finding out the best that Claude Fable 5.2 can do, or working on an open-ended problem in mathematics or scientific discovery, can justify slow turns and heavy token use. For these cases the effort level to choose is `max`. Its token consumption runs far above that of `xhigh`, the level just below it, so apart from ceiling measurements it fits only the uncommon task where neither time nor tokens are a concern.